`data-consolidate`, a skill in Anthropic's Claude for Manufacturing plugin, states its own reason for existing: the majority of real manufacturing data arrives as a file and not through a connector. By its account, a plant already runs scheduled exports from its MES, historian, inspection system and planning tool, usually into a shared drive for somebody's spreadsheet. The skill reads that folder plus the live connectors, joins everything on identifiers the plant already has, and returns one dataset with every unmatched record explained.